The Slack channel and workspace that an agent proxy profile is bound to can be read from the Compliance API event recorded when a Claude Code agent proxy credential is created in that profile. A channel looks like "C01ABC..." and is stored in `slack_channel_id`; a workspace looks like "T01ABC..." and is stored in `slack_team_id`. An Enterprise Grid organization looks like "E01ABC..." and goes in `slack_enterprise_id`, which stays empty for a workspace outside Enterprise Grid. These strings sit inside the optional `authorization_basis` object of `ccr_agent_proxy_credential_created`.